# Decision guide: controlling context in Claude Code

The context window is the material a model holds during a conversation. Several February 2026 releases of Claude Code affected its size or what goes into it. Find the situation that matches yours.

**Large tool outputs are filling the conversation.** A tool result is the output that a tool, such as Bash, returns to Claude. In version 2.1.51 (February 24, 2026), the threshold for persisting tool results to disk fell from 100K characters to 50K characters. Results above the lower limit went to disk, which reduced context window usage and helped conversations last longer. If you run an older version, updating is the step to take.

**You want a large window while using fast mode.** Version 2.1.50 (February 20, 2026) gave Opus 4.6 (fast mode) the full 1M context window.

**You don't want 1M context at all.** The environment variable `CLAUDE_CODE_DISABLE_1M_CONTEXT`, added in 2.1.50, disables 1M context window support.

**You want the most minimal session.** Simple mode, controlled by `CLAUDE_CODE_SIMPLE`, changed twice in two days:

| Version | Date | Change to simple mode |
|---|---|---|
| 2.1.49 | February 19, 2026 | Included the file edit tool in addition to the Bash tool, allowing direct file editing |
| 2.1.50 | February 20, 2026 | Also disabled MCP tools, attachments, hooks and CLAUDE.md file loading |

Simple mode suits work that needs only commands and file edits. It is the wrong choice when a task depends on project instructions in CLAUDE.md, on hooks, on attachments or on tools from an MCP server.